Certain data settings and ways of accessing Claude rule out a beta feature on Team and Enterprise plans. Using Claude through Amazon Bedrock or another third-party provider is one. Customer-managed encryption keys (CMEK), enabled HIPAA, zero data retention (ZDR, which includes ZDR for Claude Code), and some custom data retention settings are others, and the list isn't exhaustive. An organization in any of these situations has no access to the new version of Claude projects.